**Q: I've always treated JSON key order as meaningless. A colleague says it matters for our hand-built request bodies when we combine prompt caching with Resumable Messages on Claude Models on Google Cloud (Google managed). Are they right?**

Your colleague is right for that combination. Resumable Messages is a beta feature in which one turn can span several requests, each continuing from a resumption token. With prompt caching in use on the Google-managed platform, `messages` should appear in the body ahead of `resumption`, and also ahead of every other top-level field whose value changes during the turn. If you change `max_tokens` or `server_timeout_minutes` between requests, for example, place them after `messages`.

Apply this order to every request body, including the first one of the turn. Callers on the Python, Go, Java, or PHP SDK follow a different rule: they hold `max_tokens` constant for the whole turn instead of ordering fields.